**Q: How bad does a funnel leak have to be before growth-pulse leads with it?**

The threshold is 70%. The growth-pulse skill in Anthropic's small-business plugin tells Claude that if one funnel stage is losing more than 70% of what enters it, that drop-off is the headline sentence of the whole pulse, the growth readout the owner receives. The rule holds regardless of what revenue did, so even a month with rising revenue opens with the drop-off.

The skill's gotchas file gives the reasoning: the stage that loses the most is usually the highest-value finding available and is almost always cheaper to fix than a new campaign. Leading with revenue and channel mix while placing stage conversion halfway down is the pattern it marks as bad.